# Code review: a Managed Agents approval branch in Python

**Context.** The pull request adds a customer-facing client for a Claude Managed Agents session, using the `anthropic` Python SDK. Its event loop follows the simple streaming pattern. An abridged excerpt:

```python
with client.beta.sessions.events.stream(session.id) as stream:
    for event in stream:
        match event.type:
            case "agent.custom_tool_use":
                match event.evaluated_permission:
                    case "ask":
                        approved = approved_by_user(event.name, event.input)
                        client.beta.sessions.events.send(
                            session.id,
                            events=[
                                {
                                    "type": "user.tool_confirmation",
                                    "tool_use_id": event.id,
                                    "result": "allow" if approved else "deny",
                                },
                            ],
                        )
                        if approved:
                            text = call_tool(event.name, event.input)
```

**Comment 1: interrupts.** While `approved_by_user` waits on a person, an interrupt can close this call. Nothing here notices, so once the person approves, `call_tool` runs for a call that is already closed.

**Comment 2: failures.** An exception from `call_tool` ends the loop, and a failed `events.send` does too. A dropped stream or a process restart is not handled at all.

**Comment 3: other tool types.** Only `agent.custom_tool_use` is matched. If the agent has built-in or MCP tools whose calls pause for approval, the loop needs an `ask` branch for those as well.

**Requested change.** Real users rely on this client and its calls can need approval. That meets the condition for starting from the reference custom tool loop; the same would hold if a call could run past 325 seconds. The reference loop tracks each call from session events and resolves comments 1 and 2. In the port, `call_tool` and `approved_by_user` both become `async` functions.